Noor, a brand manager at a hotel group, pasted the same list of colors and fonts into every request for a slide deck, then swapped in the logo herself. Her colleagues often skipped that step, and their decks looked off-brand.

A design system replaces the pasted list. Claude Desktop v7.37095.0 (2026-11-24) added design systems (beta) for Design and Slides, the beta features for making designs and slide decks with Claude in third-party (3P) deployments. With a design system, Claude uses the brand's colors, type and logos.

There are two ways to supply one. Noor can add her own design system in Settings. To offer design system plugins to everyone, the administrator lists the plugins in `artifactsDesignSystemPlugins`. Design and Slides themselves were off by default in that release, so the administrator also has to turn them on.